**Design note: where trust comes from in workload authorization grants**

*Scope.* Our OAuth authorization server will accept workload authorization grants from Claude Managed Agents. A grant is a short-lived JWT identifying an agent and its organization; Anthropic presents it to our token endpoint, and we verify it and return an access token for our MCP server. The feature is a Claude API beta (`managed-agents-2026-04-01`), access is by request, and the format builds on the Workload Authorization Grant draft specification.

*No client credentials.* The request is a form-encoded POST with `grant_type=urn:ietf:params:oauth:grant-type:jwt-bearer` and the JWT in `assertion`. It carries `resource` from our protected resource metadata, possibly `scope`, and neither a client ID nor a secret. Identity therefore rests on the JWT.

*Issuer registration.* Once per customer, we obtain the customer issuer, the Anthropic URL for their organization, over a channel that lets us confirm who they are. We require the prefix `https://identity.anthropic.com/issuers/` and save the whole URL with their account or accounts.

*Issuer match.* `iss` must equal a saved URL exactly; the prefix alone is not a match. We will also compare `tenant`. Each Claude Managed Agents customer has its own issuer URL, while certain other issuers are shared across customers and rely on `tenant` to separate them.

*Signature.* We select the issuer's key by `kid` and demand that the grant's `alg` be the same as the key's, which is `ES256` at present. HMAC algorithms and `none` are always refused.

*Retention.* Claude Managed Agents is outside zero data retention (ZDR), apart from self-hosted Managed Agents under Legacy ZDR. Session transcripts persist until deleted, because sessions are stateful resources.